`ca.crt` under the "Your own server certificate" option of a Claude Enterprise MCP tunnel is the certificate of a self-signed root certificate authority (CA) that you create in your certificate system. The CA has to meet all the CA certificate requirements for tunnels, and it has to be dedicated to the tunnel. Dedication matters because anyone who holds a connect token (one of the tunnel's tokens, stored in the `tunnel-connect` Secret) can impersonate your proxy if they can get a certificate for your tunnel domain from that CA.